No secret appears in the lines that set up a client with the Anthropic Java SDK, since by default the client resolves its credentials from the environment where the program runs. A developer starting a Claude Managed Agents (beta) project imports one class and calls one method without arguments:

```java
import com.anthropic.client.okhttp.AnthropicOkHttpClient;

var client = AnthropicOkHttpClient.fromEnv();
```

The class behind this behavior is `AnthropicOkHttpClient`, and the method that performs the environment lookup is `fromEnv()`.